**Provisioning links for Claude Code agent proxy credentials**

The Claude Code agent proxy injects secrets, called credentials, into requests that sessions send to approved external services. Each credential belongs to an agent proxy profile, a named and reusable bundle of access policy. A provisioning link lets a teammate who does not hold the owner role supply such a credential. The Compliance API activity feed (GET `/v1/compliance/activities`) follows this process with five activity types.

The process begins when an organization owner generates a one-time link for a target profile, recorded as `ccr_agent_proxy_provisioning_link_generated`. If the owner revokes the link while it is still unfilled, the feed shows `ccr_agent_proxy_provisioning_link_revoked`.

When the teammate uses the link, `ccr_agent_proxy_provisioning_link_submitted` appears. Submission creates two things: the credential and a disabled rule. The credential takes traffic only after an organization owner enables it. A separate `ccr_agent_proxy_credential_created` event is also emitted for the credential itself.

The owner then has two choices:

- **Enable.** `ccr_agent_proxy_provisioning_link_enabled` means that the disabled rule was switched to enforce and the credential now takes traffic. The owner is the actor. To learn who supplied the credential, read the actor on the earlier submitted event.
- **Reject.** `ccr_agent_proxy_provisioning_credential_rejected` means that the credential and its disabled rule were deleted and the link was revoked. Here too the owner is the actor, and the submitter is recorded for attribution.

This request lists both outcomes:

```http
GET /v1/compliance/activities?activity_types[]=ccr_agent_proxy_provisioning_link_enabled&activity_types[]=ccr_agent_proxy_provisioning_credential_rejected
```